# How to Change the Tool Access Mode in a Claude Chat

The **Tool access** setting decides how Claude loads your connectors, meaning the services you have connected to it, into a conversation. Every user has this setting on Claude, Cowork, Claude Desktop, and Claude Mobile for iOS and Android.

## Steps

1. Open a chat with Claude.
2. Bring up the menu. You can click the "+" button in the lower left corner of the chat, or you can type "/".
3. Mouse over "Connectors," and then over "Tool access."
4. Pick one of the three modes.

## The three options in the menu

- **Auto** is the default. Claude works out which connectors to load from the task in front of it.
- **Always available** loads all of your connectors at the start of the conversation.
- **On demand** holds connectors back until Claude has searched for the ones your request calls for.

## How far your choice reaches

Tool access is a per-conversation setting. Selecting On demand in one chat affects that chat only, so a different conversation does not take on the mode because you picked it here. If you want a particular mode in several chats, set it in each of them.

You are also not locked in. The mode can be changed at any time, so you can start a conversation in Auto, find that another mode suits the work better, and return to the same menu ("+" or "/", then "Connectors," then "Tool access") to switch.